After two days stuck on a browser meeting that won't load in a fitness studio's website, a freelance developer named Tomás wants to know where he can put the question to other people. The SDK logs and troubleshooting reference in the partner-built Zoom plugin for Claude (anthropics/knowledge-work-plugins repository) names two channels for Zoom developer help. Developer support is at https://devsupport.zoom.us/, where he can open a support ticket. The developer forum is at https://devforum.zoom.us/, where he can post his question.

Since his problem is with the Web SDK, Zoom's software development kit for browsers, the reference advises including the relevant logs and the Web Tracking ID when requesting assistance. That ID is the value of the `x-zm-trackingid` response header, found in the Network tab of the browser's DevTools, and it helps Zoom support trace the session.